**Output types compared: Q4 of the launch-your-agent interview**

"What artifact comes out, and where does it need to land?" is Q4 in the interview guide of launch-your-agent, Anthropic's Claude Code skill for building on Claude Managed Agents. The guide pairs each answer with a mechanism. In the table, v0 is the agent's first version, `always_ask` is the permission policy that makes a tool ask before acting, and NEXT-DIRECTIONS is the numbered plan of later versions.

| Output | Mechanism |
|---|---|
| Markdown, text or JSON report | The default: written to `/mnt/session/outputs/` and fetched through the Files API |
| Spreadsheet, deck, document or PDF | An Anthropic skill: `xlsx`, `pptx`, `docx` or `pdf` |
| A draft inside another system (PR, ticket, email draft, CRM note) | An MCP write tool gated `always_ask` in v0, or draft-text-only output |
| A trigger in the founder's own product or backend | A custom tool with an `input_schema`, which the founder's side executes before their app returns `user.custom_tool_result` |
| Something a human must review first | A draft-only agent, with the review step in the founder's interface |
| A repeatable house format or procedure (report template, triage checklist, brand voice) | A custom skill, authored immediately if small and otherwise outlined in NEXT-DIRECTIONS |

The rows differ mainly in how far the output travels. Reports and office files are artifacts that the agent produces, while MCP write tools and custom tools reach into other systems.

One rule covers the rows that reach outward: v0 never sends, posts, merges or deletes in external systems. Drafting is the deliverable, and the send button stays with a human, or behind `always_ask`, until the founder trusts the agent. The skill also tells Claude to say what the guardrail actually is, for example "the agent drafts; sending is wired later through a connector with an ask-before-send gate", and not merely "it can't email".